**I pulled claude.ai project IDs three ways and the lists don't match. Which one is wrong?**

Probably none, since each source has its own rule for what it includes:

- **Export CSV** on the spend by project or tag page lists projects of both kinds with spend in the period you choose, up to the last 30 days.
- **The Claude Enterprise Analytics API** lists projects with activity in the period you request. For classic projects, that is chat activity.
- **List projects in the Compliance API** lists every project, including unused ones and deleted classic projects.

For project tags (beta, header `ce-project-tags-2026-10-09`), choose by the coverage you need. The Compliance API's `read:compliance_user_data` scope can read every chat, file, and project, so keep it off the key that sets tags.